The Web search switch in Claude appears in the Capabilities settings, under the heading Data sources. It controls web search, the feature that lets Claude search the web and read linked pages. Anthropic's December 16, 2026 changelog entry for Enterprise accounts pictured the switch there in the on position.